Anthropic's dollar costs for Claude models on its SWE-bench Pro coding subset are built to match how a customer's organization is metered. For every request, the part of the prompt already sent earlier is priced as a cache read, and the newly added tokens are priced as a 5-minute cache write. The token counts come from each run's own usage records and were checked against a customer ledger. Claude Fable 5.2 is the exception in method: the same rule was applied to the token totals of each attempt, not to individual requests, which makes its costs estimates.